**Keeping a research agent to a single search**

One WebSearch call per question is what the activity logs recorded for two standalone queries, one about the Claude Code SDK and one about Anthropic, in a September 12, 2025 Claude Cookbook example of a Python research agent on the Claude Agent SDK. WebSearch is the built-in web search tool. The limit in these examples was written into the question itself, which ended with the instruction "Only do one websearch and be concise".

```python
from research_agent.agent import send_query

result = await send_query("What is the Claude Code SDK? Only do one websearch and be concise")
```